Every season, an outdoor-gear shop uploads a new product catalog for its Claude-powered shopping assistant. The developer notices that catalogs from past years are still stored, though nothing refers to them now.

That is expected with the Claude Files API, the feature that holds uploaded files for use in Messages API requests. Files persist until they are deleted or until their optional expiry, and these catalogs were uploaded without one. An expiry is chosen at upload through `expires_in_seconds` and can't be changed later, so the old catalogs need an explicit delete. In the Anthropic TypeScript SDK, the developer passes the file ID:

```typescript
await client.files.delete("file_011CNha8iCJcU1wXNR6q4V8w");
```

The call is made on `client.files` of a `new Anthropic()` client, with SDK 0.119.0 or later and no beta header. Deleting a file is free.